**Q: How do I turn a block from Claude's beta response into something I can put in the next request? C#, short answer please.**

Construct the request-side type from the block's JSON:

```csharp
new BetaContentBlockParam(b.Json)
```

In that expression, `b` is a `BetaContentBlock` taken from the `Content` of a `BetaMessage`, the reply type of `client.Beta.Messages.Create`. The Anthropic C# SDK keeps response blocks (`BetaContentBlock`) and request blocks (`BetaContentBlockParam`) as separate types, and the first is not assignable to the second. No `.ToParam()` method exists in C# to bridge them. Passing the `Json` property to the param constructor is the way to resend a beta reply, and it keeps thinking and compaction blocks intact. Apply it to every block of the reply.